**Which tools does Claude get from the Mintlify connector? I'd like the full list.**

The Mintlify connector in the Claude marketplace lists 15 tools:

```
checkout
save
discard_session
read
search
list_nodes
get_session_state
diff
edit_page
write_page
create_node
update_node
move_node
delete_node
update_config
```

Five of them have "node" in the name (`list_nodes`, `create_node`, `update_node`, `move_node` and `delete_node`), two have "page" (`edit_page` and `write_page`), and two have "session" (`discard_session` and `get_session_state`). The remaining six are `checkout`, `save`, `read`, `search`, `diff` and `update_config`. The listing says the connector lets Claude search, read and edit Mintlify documentation and ship changes.